Publishing the clause table as an artifact in Claude Cowork gives a deal team one link to the contract review, where a memo would go stale once opposing counsel sends a new draft. The artifact is refreshed by re-running the review skill or scheduling it. An example request:

```
Publish that clause table as an artifact for the deal team. Re-run it against whatever the latest counterparty draft is in this folder, and keep a short "what changed since last turn" note at the top.
```